Advisor-side `caching`, set on the tool definition of the Claude API's beta advisor tool, relies on a stable prefix. The advisor model, which an executor model consults for guidance, gets a prompt on call N equal to the prompt from call N-1 with one more segment appended. Every call writes a cache entry, and the following call reads up to that point and pays only for the delta. From the second `advisor_message` iteration onward, `cache_read_input_tokens` is non-zero.